Attributing a local session to a person in the Claude Compliance API still works after that person's account is deleted or they leave every organization the API key may read. In those two cases `user.email_address` comes back null, and it is null on every messages endpoint response because that endpoint resolves no email addresses. The dependable value is `user.id`, which starts with `user_` and is always populated. Both fields belong to the `user` object, representing whoever was authenticated when the session took place.